**The MuleSoft plugin for Claude: what it is and what it covers**

MuleSoft appears in the Claude marketplace as a plugin that users can add to Claude. Its listing carries the tagline "Govern, manage, and observe your entire Agent ecosystem." The plugin centers on the MuleSoft MCP server. MCP stands for Model Context Protocol, and an MCP server exposes named tools, such as the ones that the MuleSoft listing enumerates.

According to the listing, the MuleSoft MCP server provides governed access to an organization's entire IT landscape, which it describes as four kinds of asset: APIs, agents, MCP servers and LLMs (large language models). The purpose that the listing gives for this access is to accelerate production-ready AI at scale.

Four key features organize the listing's description: Scan, Discover, Govern and Monitor. The first two concern finding out what an organization has.

Scan, as the listing presents it, surfaces services automatically, so that nobody has to catalog them by hand. The platforms named for it are AWS Bedrock, Kong, Apigee and Google Vertex, followed by "and more," which signals that the four named platforms are not the full set.

Discover is the feature for looking through the landscape. The listing says that it lets users search and browse APIs, agents, MCP servers and LLMs in one place, the same four asset types that make up the IT landscape in its overall description.

Govern and Monitor, the remaining two features, deal with applying policy to those assets and with watching how they run.